# Runbook review: a Kubernetes restore of self-hosted Claude Managed Agents

A team drafted this runbook for restoring its database without letting paused agents run.

```
1. Scale each cma-dispatcher Deployment to 0.
2. Restore the backup.
3. helm upgrade the server chart and the sandbox chart.
4. Pause agents again.
5. Scale the dispatcher up. If trouble appears, helm rollback.
```

**Line 1 is incomplete.** The dispatcher starts sandboxes, but pods keep running after the scale-down, and each suspect sandbox needs its own stop. The team's workers and the applications that call the server must be stopped as well. An administrator should also note the `pausing` and `paused` agents from every page of `GET /v1/agents?include_archived=true`, and repeat the read just before the servers stop.

**Line 3 starts sandboxes too early.** Upgrading the sandbox chart launches them, so only the server chart belongs here. With autoscaling, the usual `helm upgrade` leaves stopped servers stopped, and the two-step procedure for autoscaled servers is required. A failed `helm upgrade` has to be fixed before continuing, even when the servers are ready.

**Line 5 can bypass the volume protection.** Before sandboxes start, `dispatcher.retentionDays` is set to `0` in each sandbox values file so that idle sessions keep `/workspace`. The start must apply that value. Bring up the workers, then run `helm upgrade` on each release of the sandbox chart, which starts its dispatcher. If it halts on a conflict over `.spec.replicas` alone, repeat it with `--force-conflicts`. The dispatcher should not be scaled up first, and `helm rollback` is ruled out because it can raise the value again.